**Q: Say I've got a saved list of candidates and I want to know whether anyone on it has switched jobs or moved up. Does the Lusha Talent Sourcing plugin for Claude have anything for that?**

Yes, that is the job of `keep-a-list-live`, one of three skills (named tasks with a stated use) included in the Lusha Talent Sourcing plugin. Its description in the Claude marketplace listing begins: "Report what changed on a saved candidate list, and work the list." The listing says the skill is meant for when the user asks what has changed, asks to refresh or update a list, or asks whether anyone has moved or been promoted. A question such as "Has anyone on my list been promoted?" matches that last case directly.